**Q: Claude Code threw an SSL certificate error while I was logging in. Is that an authentication failure?**

Even during login, Claude Code classes certificate failures as network errors. That covers `SSL certificate error (...)` when it appears at login or startup, along with these messages:

- `SSL certificate verification failed`
- `Self-signed certificate detected`
- `unable to get local issuer certificate`

The same category includes SSL certificate errors that contain any of these codes: `PERMITTED_VIOLATION`, `EXCLUDED_VIOLATION`, `NAME_CONSTRAINTS_WITHOUT_SANS` or `UNSUPPORTED_CONSTRAINT_TYPE`.

When you troubleshoot one of them, look under network errors instead of authentication errors such as an expired login.